The GitHub repository anthropics/skills is where official example skills and the Agent Skills spec live, according to the skills README of anthropics/claude-code-playground. That README draws the distinction because its own `skills/` directory holds something different: reusable skills that the Anthropic DevRel team uses itself, shared as-is in a repository that is not an official Anthropic product.